**Besides a general web search, where does the earnings-reviewer plugin tell Claude to look for a company's newest results? And what if that site is a mess?**

The workflow of the plugin's earnings-analysis skill, in Anthropic's anthropics/financial-services repository, points to the company's investor relations site, at `investor.[company].com` or `[company].com/investors`. There Claude is told to open the "Press Releases," "News" or "Earnings" area and sort by date to find the most recent release, looking for keywords such as "earnings," "results," "financial results" and "quarterly results." When the investor relations site is unclear, the workflow gives two alternatives. One is web search. The other is SEC EDGAR, where Claude searches for the company and checks the most recent filing date of a 10-Q (quarterly) or 10-K (annual).